A Beta token is a credential that appears on the page of some MCP tunnels in Claude Enterprise, under **Organization settings > Tunnels**, and tunnel clients use it to stay connected. On release 3.0.0 or later, leave the Beta token unchanged when upgrading. Rotating it disconnects every tunnel client that uses that token.